The `thinking.block_binding` setting is editable on a resuming request in Resumable Messages (beta, Claude API), but the edit carries a risk. A different value can change which blocks Claude sees. If the visible blocks do change and the resumption token came from a stop at `max_tokens` or at the server timeout, the request returns `resumption_request_changed` in place of continuing the turn.